**The session `budget` field is attached at creation only**

`budget` is the optional spend cap on a Claude Managed Agents (beta) session, and it can be attached only in the create request. An update that adds one to a session created without it returns a 400 error, and so does an update that restores one after removal. To keep a session capped, change the existing value instead of removing it. Deployments, which copy their budget onto each session they start, are looser: `"budget": null` clears a deployment's cap, and a new cap can be set afterward.